**Allowing Anthropic's IP addresses through your KMS network rules**

Anthropic publishes its IP addresses, and the network rules on your key management service need to permit them when you use a customer-managed encryption key (CMEK). A KMS firewall or IP allowlist that leaves them out can block Anthropic's request even though the key itself might be healthy. Requests then fail with a 400 error named `cmek_key_network_blocked`. Add the published addresses to the rules, and turn to Anthropic support when the configuration seems right but the block remains.